A team comparing where to run Claude will find credited retries after refusals in beta on Microsoft Foundry, Claude Platform on AWS, the Claude API, Amazon Bedrock (including bedrock-runtime), and both the Anthropic managed and Google managed versions of Claude Models on Google Cloud. Amazon Bedrock and the Google managed offering have no workspaces, so on those the refusal's token is tied to the identity of the caller. The feature in question is fallback credit, requested with the beta header `fallback-credit-2026-07-01`.